**A subscriber points a callback at the internal network**

Reviewing his MCP server's logs, Karim finds a subscription whose callback hostname resolves to an address in `169.254.0.0/16`. His server currently POSTs to any URL a client supplies, which exposes it to server-side request forgery (SSRF), where the server is tricked into calling internal addresses.

The MCP Events extension (SEP-3415, 2026-10-05) says servers MUST validate webhook callback URLs. They SHOULD reject URLs whose resolved IP is not globally routable per the IANA IPv4 and IPv6 Special-Purpose Address Registries, unless explicitly configured to allow them. Illustrative ranges are `127.0.0.0/8`, `10.0.0.0/8`, `172.16.0.0/12`, `192.168.0.0/16`, `169.254.0.0/16`, `::1`, `fc00::/7` and `fe80::/10`.

Karim builds his blocklist from the registries and applies it at delivery time, not only at subscribe time. He MAY also keep an allowlist of permitted callback URL patterns.